Twenty minutes after launching a deployment through an MCP tool, Isabel has heard nothing. She cannot tell whether the server is still busy or dropped the call.

If the call was sent as a task, `tasks/get` answers that. It comes from SEP-1686 (Tasks, created 2025-10-20), a historical record of the experimental tasks feature in the `2025-11-25` Model Context Protocol specification. The request takes a `taskId` string and retrieves the task's current state in this shape:

```typescript
{
  taskId: string;
  status: TaskStatus;
  keepAlive: number | null;
  pollFrequency?: number;
  error?: string;
}
```

`status` is the current state, such as `working` or `completed`. `keepAlive` is the actual retention in milliseconds, with `null` meaning unlimited. The optional `pollFrequency` suggests a polling interval in milliseconds, which her client SHOULD respect. The optional `error` holds a message if the status is `failed`. The draft specification moves tasks to the `io.modelcontextprotocol/tasks` extension (SEP-2663).